`Usage` is the object found in `message.usage` on a response from `client.messages.create()` in the Anthropic Python SDK. It reports the exact token usage of that request, with the fields `input_tokens` and `output_tokens`.

```python
from anthropic import Anthropic

client = Anthropic()

message = client.messages.create(
    max_tokens=1024,
    messages=[{"role": "user", "content": "Hello, Claude"}],
    model="claude-opus-5-6",
)
print(message.usage)
```

The printed form looks like `Usage(input_tokens=25, output_tokens=13)`, which would describe a request with 25 input tokens and 13 output tokens.